**Learning MCP tools, resources and prompts**

Defining tools, resources and prompts with the Model Context Protocol (MCP) is covered step by step on Claude Academy. The lessons also address the client side, including what MCP clients are, implementing one, accessing resources and using prompts in the client, and one lesson is devoted to the server inspector. This material is grouped in the course "Building with the Claude API" under the module titled "Model Context Protocol."